# Following one conversation: where Claude Fable 5.2 thinking blocks survive

Thinking blocks carry a model's earlier reasoning from one Messages API turn to the next. This walkthrough follows a coding chat through a gateway that builds the `messages` array itself.

**Turns 1 to 4, on `claude-fable-5-2`.** The gateway returns every `thinking` block exactly as received. Empty blocks go back too.

**Turn 5, a fallback to `claude-fable-5-1`.** Claude Fable 5.1 cannot read Claude Fable 5.2's blocks, so the API drops them. The request succeeds, and Claude Fable 5.1 answers without that reasoning.

**A week later, a replay.** The saved chat is sent to Claude Fable 5.2 through a second, unlinked account. The API discards Claude Fable 5.2 thinking blocks produced by another account. To keep them, the replay must go through the originating account or one linked to it.

**The same trip on Mythos models.** Upgrading is safe for reasoning: Claude Mythos 5.2 reads Claude Mythos 5.1's blocks, so a move from `claude-mythos-5-1` to `claude-mythos-5-2` preserves them. Going back loses them. Claude Mythos 5.1 cannot read Claude Mythos 5.2's blocks, the API removes them, and the request still succeeds.

**The case that fails by default.** If the gateway edits `system`, `tools`, or earlier messages and then resends thinking, Claude Fable 5.2's prefix check returns a 400 error. Find these edits while migrating: run a session with the `thinking-binding-controls-2026-08-01` beta header and `prefix_mismatch_behavior: "drop_block"`, then log `input_transformations`. Each `prefix_binding_mismatch` entry marks something to fix. Blocks dropped because of a model switch appear under a different reason, `model_binding_mismatch`.